**Logging complete Messages API requests and responses from an Agent SDK agent**

To inspect the JSON that a Claude Agent SDK agent exchanged with the Anthropic Messages API, the bodies can be exported as two OpenTelemetry log events, `claude_code.api_request_body` and `claude_code.api_response_body`. There is a choice of storage. Untruncated copies go to a directory on disk, with each event pointing to its file through `body_ref`, when the value is `file:<dir>`. Inline copies, cut at a default of 60 KB, result from the value `1`. Either mode belongs only in pipelines approved for the agent's data. Both values are given to `OTEL_LOG_RAW_API_BODIES`.